A first Java program that talks to Claude has to create a client, hold it in a variable, build a request, pick a model and receive the response. The Anthropic Java SDK has a type for each job, brought in with these lines:

```java
import com.anthropic.client.AnthropicClient;
import com.anthropic.client.okhttp.AnthropicOkHttpClient;
import com.anthropic.models.messages.Message;
import com.anthropic.models.messages.MessageCreateParams;
import com.anthropic.models.messages.Model;
```

`AnthropicOkHttpClient` creates the client, typed as `AnthropicClient`. From `com.anthropic.models.messages`, `MessageCreateParams` holds the request, `Model` names the model, and `Message` is the response.